A technician at a sequencing facility has a folder of processed slide output and has been asked to get it ready for modeling. Nobody has told him yet whether the lab will estimate cell mixtures or build a spatial model.

The first lines are the same either way. In the scvi-tools skill of Anthropic's bio-research plugin, the DestVI workflow (deconvolution) and the resolVI workflow (spatial modeling) both read Visium data with `sc.read_visium`, compute quality control metrics, keep only spots whose `n_genes_by_counts` is above 200, and copy the counts into a layer named `counts`. Both models are later pointed at that layer with `layer="counts"`.

```python
import scanpy as sc

adata = sc.read_visium("spaceranger_output/")
sc.pp.calculate_qc_metrics(adata, inplace=True)
adata = adata[adata.obs['n_genes_by_counts'] > 200].copy()
adata.layers["counts"] = adata.X.copy()
```

The DestVI workflow names this object `adata_spatial`, and the resolVI workflow names it `adata`.